Teams that want their security information and event management (SIEM) system to warn them about changes in their Claude organization's Security posture can begin with Anthropic's sample detection rules. Expect to rewrite each query in your SIEM's own syntax, since none is tied to a specific language; a short description states what each one alerts on. The input is the set of activities recorded by the Compliance API Activity Feed, so enable the Compliance API and send those activities to the SIEM before using the rules.